"Not eligible" is the HIPAA status for every sub-feature of Claude Managed Agents. A developer checking HIPAA eligibility therefore gets the same answer whichever Managed Agents sub-feature is in question. One feature covered by that status is async tools, the beta option that is turned on at session creation so that the conversation goes on during slow tool calls.